Fourteen business days from a DMCA counter-notice is the deadline for the host to restore content when the original claimant has not sued in time. A suit filed within 10–14 business days after the counter-notice changes the result, and the material remains offline while the case is pending (17 U.S.C. §512(g)(2)(C)). Both branches appear in the pre-delivery gate that Anthropic's ip-legal takedown skill, in the claude-for-legal repository, presents under `/ip-legal:takedown --counter`.